Trading on any exchange requires Optiver's systems to be connected to it first, and the protocols carrying orders and prices come in a version particular to each exchange. Four jobs have to be handled on each such link: logging in, heartbeats, sequencing messages and recovering from errors. The software responsible for them is called the session-management component, and no connection at the trading firm goes without one.